To show an article beside Claude's commentary, a chess study tool downloads each annotated game page a second time after Claude has read it. The developer would like to drop that extra download.

With the web fetch tool in the Claude Messages API, fetched web content is returned to the caller in the API response. In a streamed response it arrives in a `web_fetch_tool_result` block:

```json
{
  "type": "web_fetch_tool_result",
  "tool_use_id": "srvtoolu_xyz789",
  "content": {
    "type": "web_fetch_result",
    "url": "https://example.com/article",
    "content": {
      "type": "document",
      "source": {"type": "text", "media_type": "text/plain", "data": "Article content..."}
    }
  }
}
```

The page text sits in the `data` field, ready to display. The request itself has a separate destination. The chess site's publisher might keep request data such as the fetched URL and request metadata, and any such retention is governed by that publisher's own policies.